To lay out Zoom meeting video in a Windows app while the SDK does the drawing, a developer needs a manager, a container and elements. `CreateCustomizedUIMgr()` and `DestroyCustomizedUIMgr()` handle the manager. `ICustomizedUIMgr::CreateVideoContainer()` and `DestroyVideoContainer()` handle the container, and `ICustomizedVideoContainer::CreateVideoElement()` makes elements. `IActiveVideoRenderElement` offers `Start()` and `Stop()`, `INormalVideoRenderElement` offers `Subscribe(userId)`, and `IVideoRenderElement` offers `SetPos(RECT)`, `Show()` and `Hide()`. The partner-built Zoom plugin's Meeting SDK (Windows) skill lists these as the key APIs of SDK-rendered custom UI in the Zoom Meeting SDK.